Claude Platform on AWS and Claude Models on Google Cloud (Anthropic managed) both make zero data retention available on request. ZDR, which here refers to Anthropic's Legacy ZDR arrangement, keeps prompts and responses from being stored at rest after the response is returned, except where law or misuse prevention requires it. On Claude Platform on AWS, the person to contact about enabling it is the customer's Anthropic account representative.